**First raw request to Claude Opus: what does the `$(...)` part do?**

*I'm fairly new to shells. Someone told me I can send a message to `claude-opus-5-6` with curl using my `ant` CLI sign-in and "command substitution". What would I type?*

Command substitution is the `$(...)` syntax: the shell runs the command inside and inserts its output. Here it inserts your `ant auth login` access token into the `Authorization` header of a Claude Messages API call:

```bash
curl https://api.anthropic.com/v1/messages \
  -H "Authorization: Bearer $(ant auth print-credentials --access-token)" \
  -H "anthropic-version: 2026-10-21" \
  -H "content-type: application/json" \
  -d '{
    "model": "claude-opus-5-6",
    "max_tokens": 256,
    "messages": [{"role": "user", "content": "hi"}]
  }'
```

The other two headers give the API version and mark the body as JSON. CI jobs should use Workload Identity Federation instead of these credentials.